**I'm defining a type for the permission records that come back when I list a Claude Enterprise role's permissions. Which fields does each record carry?**

Every item in the `data` array from the Claude API's List RBAC Role Permissions endpoint has three fields:

- `action` is a string naming what the permission grants on the resource.
- `resource` is an object describing what the permission applies to. Its own `type` determines which identifier fields are present.
- `type` is always `"rbac_role_permission"`.

```json
{
  "action": "use",
  "resource": {
    "organization_id": "3c4f5e6d-7a8b-49c0-9d1e-2f3a4b5c6d7e",
    "type": "organization"
  },
  "type": "rbac_role_permission"
}
```

The outer `type` labels the record, while `resource.type` names the kind of resource. RBAC means role-based access control, and this API is available to Claude Enterprise organizations only.